Older sessions do not change runtime when a self-hosted Claude Managed Agents install on Kubernetes adopts gVisor or Kata. They remain under `runc`, the standard container runtime, where agents' commands share the node's kernel. Ending them takes two actions in a fixed order. Start by saving copies of the files you want to keep. Then archive the sessions, which deletes their `/workspace` volumes.